**`resolveSettings()` (alpha)**

`resolveSettings()` is an alpha function that version 0.2.136 of the Claude Agent SDK for TypeScript added. It inspects the effective merged settings without spawning the Claude CLI. For parity with CLI startup it also reads MDM (mobile device management) sources: plist, and the registry locations HKLM and HKCU.